**Q: Can I grab the half-written reasoning from an interrupted response and paste it into my next Claude API request? Resumable Messages is turned on.**

No. With Resumable Messages on, an unfinished `thinking` block is handled differently from a completed one in three ways. It's left out of the response's `content`, it has no signature, and it can't be sent back in a later request.

The token is the only thing that continues that block. Your code should therefore hold on to the token and resume with it, and it shouldn't try to rebuild the partial block by hand. If you look through `content` after such a response and find no trace of the thinking that was in progress, that absence is expected.